Priya paid for her Claude Max subscription ten days ago. Now her law-office partners have agreed to share a Claude Team plan, and she is upgrading from her own account. She plans to cancel Max by hand first and worries about losing the rest of the period that she already paid for.

An in-place upgrade makes that step unnecessary. In-place means that her existing organization becomes the Team organization, which is the default when the "Keep your personal account separate" checkbox is shown and left unchecked. During that upgrade, an individual Pro or Max subscription is cancelled automatically, and a prorated refund is issued for the unused portion of the billing period.

Refunds usually appear immediately, but they can take a few days after the Team payment clears. Subscriptions bought through the Apple App Store work differently: by default they upgrade to a new, separate Team organization.